Adding up the size of everything an organization keeps in the Claude Files API, where total storage is 1 TB per organization, requires visiting all pages of the file list. The Python SDK fetches those pages automatically when you loop over the list result itself. Reading `.data` would stop after the first page and leave any later pages out of the total. The call to iterate is `client.files.list()`, which needs SDK 0.124.0 or later.

```python
import anthropic

client = anthropic.Anthropic()

total = 0
for f in client.files.list():
    total += f.size_bytes
print(f"{total} bytes stored")
```